# Post-cutover numbers for the Claude API look wrong or are missing

A cheaper configuration passed its eval, ran in shadow against live traffic and went to production. The next job is to confirm the saving in the usage and cost reports. These are the common ways that check goes wrong.

**Today's dollars cannot be found.**
No legacy report carries the current day's dollar amounts. Read them from `/analytics/cost`, and wait until its `data_refreshed_at` covers both the before window and the after window. If tokens are enough for now, a Console organization can query `usage_report/messages` with hourly buckets for both windows.

**The before and after figures do not seem comparable.**
Check how each side was fetched:
- Both come from one API, not one from each of two reports.
- The bucket width is identical.
- Each window starts and ends on a bucket boundary.
- `ending_at` is no later than a `data_refreshed_at` value that you have already seen.

**Spend was about twice normal just before the cutover.**
That is expected when the window includes the shadow run. Shadow-running the winning configuration on live traffic roughly doubles production spend for as long as it lasts.

**The report shows totals that include other applications.**
Confirmation from the reports works only where traffic is attributable to the workload. An API key shared with other workloads can make that impossible, and in that case the reports cannot confirm this change's saving.

**The reports look good, so can the eval be switched off?**
Leave it running after cutover. The keep-or-revert decision was made on eval evidence, and the reports speak to spend, not to pass rate.